An elevator maintenance manager wants finished jobs closed out automatically and says plainly that she doesn't want to be asked about each one.

Under the build-connector skill in Anthropic's Small Business plugin, Claude still asks. The skill tells Claude to put every write, meaning any change a connector makes to her data, behind an approval gate that states what will change. Its example for a work order looks like this:

```
This would mark WO-4471 complete and set the close date to today.
Confirm?
```

The gate names the record, spells out both changes, and requests confirmation. On whether an owner can waive it, the skill says: "This holds regardless of what the owner requested. It is not a preference." The reason it gives is that a connector modifying the system of record unattended can do damage that nobody notices for weeks.